Which Claude models can a brand-new AWS customer count on? The question comes up when a community theater's volunteer developer plans a tool that drafts playbill blurbs and wants to shortlist models without worrying about eligibility.

In Claude in Amazon Bedrock, access criteria are set model by model, and six models are open to all Amazon Bedrock customers:

- Claude Fable 5.1
- Claude Fable 5
- Claude Opus 4.8
- Claude Opus 4.7
- Claude Sonnet 5
- Claude Haiku 4.5

Any of these can go on the shortlist. For a Claude model outside this list, the volunteer checks its criteria on the Amazon Bedrock model access page in the AWS console. Before making calls, the account still needs Amazon Bedrock model access enabled for the models it will use.